**`==` on the Subject prefix never matches**

The `==` operator, applied to the **Subject prefix** in a Google Cloud attribute condition for Claude Tag's federated agent access, rejects every token:

```
assertion.sub == "wimse://identity.anthropic.com/org/<your organization ID>/agent/"
```

Each real subject continues past the prefix with an agent's ID, so exact equality with the prefix alone is impossible. Reserve `==` for a full subject, and test the prefix with `startsWith`:

```
assertion.sub.startsWith("wimse://identity.anthropic.com/org/<your organization ID>/agent/")
```